# Incident review: cache reuse fell after an effort selector shipped

**What happened.** A coding assistant built on the Claude Messages API and Claude Fable 5.1 added a selector that let users switch effort mid-chat. The implementation rewrote the request's top-level `output_config.effort` whenever the selector moved. Cache reuse dropped on requests that followed a switch, and reviewers saw replies that still resembled the old level.

**Cause.** Both symptoms match known properties of a top-level change. Editing that value between requests can invalidate some or all of the prompt cache. On Claude Fable 5.1 it is also a less reliable way to steer: the earlier replies in the conversation were produced at the previous level, and the model leans toward staying consistent with them.

**Fix.** The team moved to per-message effort, a beta feature enabled with the `mid-conversation-output-config-2026-07-01` beta header. The top-level value is now chosen once per conversation and never edited. A selector change appends one entry to `messages`, a system message with empty content that carries only the level:

```json
{"role": "system", "content": [], "output_config": {"effort": "low"}}
```

**Why the cache survives.** The new level arrives at the end of the history. Nothing ahead of that entry is altered, and neither is the top-level value, so the cached prefix continues to match.

**Follow-up finding.** One engineer planned to append the entry on every request, believing that it covered a single reply. That is unnecessary. After the level starts, it governs later turns until another message changes it. The application therefore writes a new entry only when the user picks a different level, and it leaves earlier entries where they are.